The Enterprise Admin Console setup for Claude Platform on AWS in Claude Desktop on 3P has three steps that come before anything is entered on claude.ai. First, update every device to Claude Desktop 19.9903.0 or later. Second, allow network access from those devices to the Claude Platform on AWS hosts. Third, prepare AWS sign-in, an AWS profile or a helper script, and test the connection in the app on a device that the console doesn't manage.